`POST /api/v2/shipments/batch` is the backward compatibility endpoint in the sample TypeScript REST API of Anthropic's Code Modernization Playbook. It requires authentication and accepts an uploaded file in either the legacy CSV format or JSON. The shipments are created with `Promise.allSettled`, and the response is HTTP 207 with counts of total, successful and failed records.

```typescript
this.router.post('/api/v2/shipments/batch',
  this.authenticate,
  upload.single('file'),
  async (req: Request, res: Response) => {
    // Support legacy CSV format while providing modern API benefits
    const shipments = req.body.format === 'csv'
      ? await this.parseCSVFile(req.file)
      : JSON.parse(req.file.buffer.toString());

    const results = await Promise.allSettled(
      shipments.map(s => this.createShipment(s, req.partner))
    );

    res.status(207).json({
      total: results.length,
      successful: results.filter(r => r.status === 'fulfilled').length,
      failed: results.filter(r => r.status === 'rejected').length
    });
  }
);
```